Enterprise Frontier Safeguards (EFS) access for Google Cloud's Agent Platform is granted through the customer's Anthropic account team, which also hands over the setup guide for this beta feature. Customers who have no account team contact the Anthropic sales team at https://claude.com/contact-sales. One disclosure comes first: the customer says whether data retention or data sharing is on for any Claude model in its projects.